Yesterday, Farid created an empty Google Cloud project for a tool that drafts event itineraries for wedding planners. He has blocked out an afternoon to script changes to Google's retention and sharing switches, assuming that they need attention before his customers' requests go to Claude.

He can have the afternoon back. Enterprise Frontier Safeguards (EFS), the beta feature that keeps retained prompts and responses in a platform's own bucket, requires Google's data retention and data sharing settings to be off for Claude models in each linked project. In a new project both settings start off, so Farid skips that part of setup. Any older project that he linked still has to be checked.

One group should pause before touching anything: an organization that uses the Cyber Verification Program asks its Anthropic account team first, whichever of the two settings it wants to change.